**One thread is over budget, another wants a tool answer. Which status wins?**

*In a Claude Managed Agents session, one thread paused at the spending cap while another is waiting for me to approve a tool call. What will the session report, and should I hold off replying until I fix the budget?*

The session-level `stop_reason` is `requires_action` in this mixed state, not `budget_reached`. The pending tool ask, a call waiting on your input, is what the session reports.

There is no need to hold off. Settling the ask does not trigger a model request, so answer it the way you normally would. For an approval, that means sending `user.tool_confirmation`. For a custom tool call, send `user.custom_tool_result`. Both are among the settle events that a session accepts at its cap.